# Ending a turn in Resumable Messages

Resumable Messages, a beta feature of the Claude API enabled with the `resumption-2026-10-08` header, let a single assistant turn run across several requests. A paused response carries a resumption token in `stop_details.resumption`, and the client returns that token to continue.

The loop has one exit test: whether `stop_details` still holds a token whose type is `available`. Once it doesn't, the client stops resuming. At stops such as `end_turn` and `tool_use`, the `resumption` field is missing from `stop_details` entirely, so code should not assume that it exists.

What happens next depends on `stop_reason`. Six values are handled under the stop-reason rules of Resumable Messages:

- `tool_use`
- `refusal`
- `model_context_window_exceeded`
- `max_tokens`
- `server_timeout`
- `pause_turn`

One rule deserves particular attention: tool calls that appear in a refused response must not be run.

A value such as `end_turn` means that the turn is over. The client appends the final `content` to the one `assistant` message that has collected the complete blocks of the whole turn. The next `user` message then goes out without a token.

There is a rare exception. If the last response reports `schema_enforcement_failed`, the client throws that response away. Its blocks are not appended to the `assistant` message, and none of its tool calls are executed.